**Showing an agent's notes without its reasoning**

An agent interface may need to tell users what Claude is doing, with a line such as "Tokens in auth.py last an hour. Checking whether session.py refreshes them.", and still not display the model's reasoning. On the Claude API, the beta feature for this is progress updates, supported on models including Claude Opus 5.6 and Claude Sonnet 5.6. Setting `display: "updates"` with the `thinking-display-updates-2026-08-18` beta means any `thinking` block with text can be shown as a between-call note. The `"summarized"` value fits less well, since nothing in it distinguishes updates from reasoning.